**Q: We had this same defect before and our fix clearly didn't stick. My understanding is that the Claude for Manufacturing root-cause-capa skill leaves that history in the customer's 8D. Correct?**

Correct. The skill keeps a recurrence in the customer-facing 8D, the corrective-action report the customer receives. If the problem has happened before and the previous fix did not hold, its position is that the customer is entitled to know. Taking the recurrence out is, in the skill's words, "not redaction, it is misrepresentation". The skill also says that such a removal is the thing that ends a supplier relationship when it comes out later, and it expects that it does come out.